# Briefing: what the ai-governance-legal practice profile holds

The `ai-governance-legal` plugin, published by Anthropic in the claude-for-legal repository on GitHub, keeps a team's settings in a practice profile. When a user runs `/ai-governance-legal:customize`, the skill has Claude lay the profile out in groups and summarize the current value of each in a single line. Five of the groups are company, people, AI policy commitments, workflow and integrations. The other six are described here.

**Regulatory footprint.** This group records what is in scope among the EU AI Act, state AI laws and sector regulators.

**Risk posture.** The setting takes one of three values: conservative, middle or aggressive.

**Use case registry.** Entries are marked approved, conditional or never, and each keeps the conditions attached to it.

**AI system inventory.** For every system, the inventory notes its role, such as provider or deployer, and its tier under the EU AI Act. The inventory also has a dedicated editor, opened with `/ai-governance-legal:ai-inventory`.

**Vendor AI governance.** The team's vendor AI playbook positions live here, among them training-on-data, liability and model-change notice.

**Impact assessment house style.** An AI impact assessment is abbreviated AIA in the plugin. This group sets the order of an AIA's sections, the format used for risk scoring and the stakeholder framing.